**Running hook logic only for certain files**

Limiting a Claude Agent SDK tool hook to `.md` files cannot be done with the matcher pattern, because for tool events that pattern sees the tool's name and none of its arguments. The check belongs in the callback body. In TypeScript, cast the input to `PreToolUseHookInput`, pull out the path, and exit early with `{}` when the extension differs. The field that carries the path is `tool_input.file_path`.

```typescript
const markdownOnly: HookCallback = async (input, toolUseID, { signal }) => {
  const preInput = input as PreToolUseHookInput;
  const toolInput = preInput.tool_input as Record<string, unknown>;
  const filePath = toolInput?.file_path as string;
  if (!filePath?.endsWith(".md")) return {};
  console.log(`Markdown file: ${filePath}`);
  return {};
};
```